The scvi-tools skill in Anthropic's Bio-Research plugin is meant for seven named single-cell tasks, each tied to a model or method. Data integration and batch correction use scVI or scANVI, ATAC-seq analysis uses PeakVI, CITE-seq multi-modal analysis uses totalVI, and multiome RNA+ATAC analysis uses MultiVI. Spatial transcriptomics deconvolution goes to DestVI, label transfer and reference mapping go to scANVI or scArches, and RNA velocity goes to veloVI. The skill also covers any other deep learning-based single-cell method, including learning latent representations of single-cell data.